A new hire has used a 7% discount rate for a fast-growing technology company. His manager thinks it looks low and wants a quick reference for what is normal.

Task 3 (Valuation Analysis) of the initiating-coverage skill, in Anthropic's anthropics/financial-services repository, includes a reasonableness check on WACC, the weighted average cost of capital used to discount future cash flows. It asks whether WACC falls in the 8-14% range for typical companies, then gives two bands by company type. Tech or high-growth companies are placed at 10-14%, and mature or stable companies at 7-10%. Against these figures, 7% sits at the bottom of the mature band and three points under the floor for a high-growth technology firm, so the new hire's rate does not pass. The check is one of seven that Task 3 says to always perform.